**Q: I'm new to vision stuff. If I crop out the tiny chart label and send just that to Claude, why would I also blow it up? Upscaling doesn't add pixels of real information, does it?**

The gain comes from how Claude measures images, which is in visual tokens, one per 28×28-pixel patch. The larger a crop is drawn, the more patches each element inside it covers, and that is what makes a small label or two closely spaced lines legible. For this reason the Claude Cookbook's Python zoom tool magnifies every crop to the largest aspect-preserving size within the model's image limits: 2576 pixels and 4784 visual tokens on high-resolution-tier models such as claude-fable-5 and claude-sonnet-5, or 1568 pixels and 1568 tokens on standard-tier models. The tool also cuts the crop from the full-resolution original, so it uses every pixel available.